Async tools, on the Claude Messages API, target custom tools whose run time is measured in minutes. A test run, a build, and a job on another system are typical cases. The feature lets an application reply to a call immediately and send the outcome later, but that later delivery usually costs one more request and one more response. A tool that finishes within seconds is therefore simpler to handle with an ordinary `tool_result` that carries the outcome directly.